A failed clone in Claude Code calls for a different network check depending on where the session runs. For a session in a self-hosted environment that can't clone from GitHub Enterprise Server, find out whether that environment's runner can reach the GHES instance. Timeouts in Anthropic-hosted cloud sessions lead instead to the firewall and Anthropic's outbound IP addresses. Both checks apply to organizations on Team or Enterprise plans, the ones that can use Claude Code with a self-managed GitHub instance.